**Threat model: who else could obtain a Claude API token through Google federation**

All Google-signed identity tokens in this setup share one issuer, `https://accounts.google.com`. Under Workload Identity Federation (WIF), where a Google Cloud workload trades such a token for a Claude API access token, the Anthropic federation rule separates your workload from other holders of Google tokens. Three scenarios show which setting matters.

**An unrelated organization's service account presents a token.**
*Exposure:* a rule whose `subject_prefix` ends in `*`. Arbitrary service accounts in any Google Cloud project can satisfy that pattern, and each one that does could receive a federated Anthropic token.
*Mitigation:* never use `subject_prefix` for Google tokens. No choice of prefix is safe, because Google's `sub` claim is an opaque numeric unique ID without a stable leading portion. Enter the whole ID in `claims.sub`.

**A token comes from nodes outside the intended project.**
*Exposure:* a rule for a Google Kubernetes Engine (GKE) workload that says nothing about the project.
*Mitigation:* for identity tokens requested with `format=full`, add a `condition` such as the following, which limits the rule to a single project's nodes.

```text
claims.google.compute_engine.project_id == "my-project"
```

**Staging access has to be cut off quickly.**
*Exposure:* staging and production depend on one shared rule, so revoking it affects both.
*Mitigation:* add a separate federation rule for each environment. Revoking the staging rule then leaves production's rule in place, and the reverse also holds.

After applying these changes, run the token exchange from the workload. If it fails with a `401` `authentication_error` (message `Authentication failed`), the authentication history page in the Claude Console shows the deny reason.